**Where the DCF and sensitivity code lives in the Cookbook's modeling skill**

To read the Python behind the valuation example in the Claude Cookbook notebook "Building custom Skills for Claude" (published October 15, 2025), look for two files. Discounted cash flow valuation is handled in `dcf_model.py`, and the framework for sensitivity analysis is in `sensitivity_analysis.py`. Both belong to the Financial Modeling Suite, a custom skill for Claude, and both sit in its folder, `creating-financial-models`, inside the `custom_skills` directory. When that folder is missing, the upload cell prints a "Skill directory not found" warning and uploads nothing.

```text
custom_skills/
  creating-financial-models/
    dcf_model.py
    sensitivity_analysis.py
```